**`CLAUDE_TEST_ENVIRONMENT_ID` and the test-run steps**

`CLAUDE_TEST_ENVIRONMENT_ID` tells the end-to-end test script which Claude Code self-hosted environment (public beta on Team and Enterprise plans) to use. After creating an environment, follow these steps on the CI host:

1. Export `E2E_REPLY_DIR` and install the capture Stop hook, which writes Claude's replies there for the script to read.
2. Start a runner with `SELF_HOSTED_RUNNER_ENVIRONMENT_SECRET=$ENVIRONMENT_SECRET` and `--lock-to-account <email>`, giving the email that `claude -p` is signed in with.
3. Export `CLAUDE_TEST_ENVIRONMENT_ID` with the value of `$ENVIRONMENT_ID`.
4. Run the test script.

`$ENVIRONMENT_ID` and `$ENVIRONMENT_SECRET` come from the create call's response.